Machine-readable results from a check of Anthropic's beta Access Transparency transparency log contain the same information as the printed report: the origin, the tree size and root hash of the verified checkpoint, the starting tree size of the append-only check, and event counts by outcome. An event counts as Verified when a leaf rebuilt from it is committed at its index, Pending when no published checkpoint reaches that index yet, Not logged when it was served with no index, or Failed. Passing `--json` to `axt-verify` produces this output, with a JSON object on each line.